**Worked Example: Collecting Scopes for a Zoom Contact Center Queue Dashboard**

Suppose a developer is planning a dashboard for Zoom Contact Center queues and looks up each endpoint in the granular OAuth scopes reference of the Zoom plugin for Claude. That reference lists the scope, or permission string, for every endpoint.

*Step 1: queue and agent history.* The developer picks two endpoints from Reports V2 (CX Analytics), where each historical dataset has its own `contact_center:read:dataset_<name>:admin` scope. Queue performance maps to `dataset_queue_performance` and agent performance to `dataset_agent_performance`. The other five datasets would each add a scope: `dataset_flow_performance`, `dataset_disposition`, `dataset_agent_timecard`, `dataset_engagement` and `dataset_outbound_dialer_performance`.

*Step 2: legacy reports.* Three Legacy Reports endpoints are also wanted. List historical queue reports uses `contact_center:read:queue_report:admin`, List agent's status history reports uses `contact_center:read:agent_status_report:admin`, and List historical detail reports uses `contact_center:read:engagement_report:admin`.

*Step 3: recordings.* The dashboard calls List queue recordings and List engagement recordings. For List queue recordings, and likewise for List a user's recordings, the reference shows both `contact_center:read:list_recordings:admin` and the non-admin `contact_center:read:list_recordings`. For List engagement recordings and List recordings, it shows only the admin form. The admin scope is therefore the one listed for both of the dashboard's calls.

*Step 4: messaging.* Send an SMS adds the only write scope in the plan.

The collected list:

```
contact_center:read:dataset_queue_performance:admin
contact_center:read:dataset_agent_performance:admin
contact_center:read:queue_report:admin
contact_center:read:agent_status_report:admin
contact_center:read:engagement_report:admin
contact_center:read:list_recordings:admin
contact_center:write:sms:admin
```

Seven scopes correspond to the dashboard's eight endpoints, because the two recording calls share one.